A wall-mounted screen in the office of a podcast hosting startup is meant to show Claude Code activity as it happens. Its developer polls the organization's usage report every thirty seconds and wonders why the tiles barely move.

The endpoint being polled, `/v1/organizations/usage_report/claude_code`, belongs to the Claude Code Analytics API, and that API has no real-time mode. It returns daily aggregated metrics only, one UTC day per request, and excludes data less than 1 hour old. Faster polling cannot produce a live feed.

For real-time monitoring of Claude Code, the option to consider is the OpenTelemetry integration, described at https://code.claude.com/docs/en/monitoring-usage, which also serves custom metrics and alerting. The Analytics API remains a good fit for a second tile with yesterday's sessions, commits and estimated cost.